Thirty days is the cutoff for counting a lead's engagement. A lead whose signals are all older than that receives an engagement score of 0, and its talking point says that the signals are stale, states the date of the last one, and advises approaching the contact as cold outreach. This cap, meant to stop old activity from inflating scores, is an instruction to Claude in the lead-triage skill of Anthropic's Small Business plugin.